**If I let Claude Tag use one of my connectors in a channel, I can still cut it off later, can't I?**

You can. Anthropic states that you can disconnect a connector at any time. More broadly, personal connectors in Claude Tag, which are the tools linked to your own Claude account, leave two decisions with you: what Claude reaches and what the Slack channel sees. This is the same control you have when you use your connectors in a direct message. Nobody else in the channel can use your connectors, and you can choose to review each response before it posts.